Kenji, a podcast producer, is refining his show-notes instructions with Claude in chat. The instructions span three files, and he keeps typing messages like "in the second file, third paragraph, change the tone," one fix per message.

He is iterating on a custom skill, a folder with a skill.md file and supporting files, and in chat the skill files open beside the conversation, where he can edit them directly. He highlights the text he wants changed, clicks "Edit with Claude," and types his request. Because his skill has multiple files, he can leave edit requests across all of them and send them together, and Claude applies them in one pass.

Skills are available on Free, Pro, Max, Ultra, Team and Enterprise plans and require code execution to be enabled.